Lab technicians talk to an agent that launches long simulation runs through a tool. While a run is underway they often send a follow-up question, and the developer wants the agent to reply or carry on with other steps instead of sitting on the pending call.

Async tools in Claude Managed Agents (beta) fit this case: they let the agent keep working and respond to messages while its tool calls run. They are switched on at session creation by setting `async_tools` to `{"type": "enabled"}`. In Python:

```python
session = client.beta.sessions.create(
    agent=agent.id,
    environment_id=environment.id,
    async_tools={"type": "enabled"},
)
```

Java and PHP name the field `asyncTools`, and C# and Go name it `AsyncTools`. The setting changes how the client answers tool calls, so the developer should read the guide to async tools in Claude Managed Agents before enabling it on an existing integration.